**Q: I'm using the Zoom plugin for Claude and want to fetch a meeting and then react to what happens inside it from the browser. Which skills does that take?**

That is Pattern 3 in "Retrieve Meeting Details and Subscribe to Events", a guide included with the partner-built Zoom plugin in the GitHub repository anthropics/knowledge-work-plugins. The pattern's full title is "REST API + Meeting SDK Events (Client-Side In-Meeting)". It chains two of the plugin's skills in order: `zoom-rest-api` → `zoom-meeting-sdk`. The first skill covers the REST call that retrieves the meeting's details. The second covers joining the meeting in the browser through Zoom's Meeting SDK and listening to the events that happen there.